**Document type determines citation granularity**

Document type, in the Claude API citations feature, affects both how citations behave and how much text each one covers. The Claude Cookbook demonstrates this with `claude-sonnet-5-5` and one set of help center articles for PetWorld, a made-up company. Sent as plain text documents, the articles are chunked into sentences automatically and cited at sentence level. Sent as custom content documents, each with the article as a single developer-defined chunk, the same articles are cited whole.